The link between an Amazon Bedrock project and a user profile stays fixed under Enterprise Frontier Safeguards (EFS): a linked project can't move to another profile. An end customer who needs a different profile therefore goes through onboarding again, with a new profile and a new project. The profile, which identifies the customer to Anthropic, shouldn't change at all. A platform that has to change it should do so no more than once in any 30-day period.